Each ticket Anders picks up begins the same way: he opens the issue tracker, copies the description and comments, and pastes them into Claude Code. He would like it to read the ticket directly.

MCP is what connects Claude Code to external tools such as GitHub, Linear, Slack, a database or an observability stack. Once connected, Claude can read issues, query data and work the same tools he does. An issue tracker is a common first connector.

Setting up a first MCP server takes three steps:

1. Add a `.mcp.json` file at the project root, or use `claude mcp add`.
2. In each entry, name a server package plus any env vars it needs, usually an auth token.
3. Restart Claude Code and run `/mcp` to confirm that the server is connected.